**Inventory audit: Claude 4-series models that still use effort**

A platform team catalogued its services that call Claude 4-series models through the Messages API with `output_config.effort`, the setting that trades response thoroughness for token efficiency. The goal was to learn which cloud platforms list effort for each model. The findings fall into three groups.

**Group A: Claude Opus 4.8.** It is the only 4-series model on Microsoft Foundry (hosted on Azure), whose effort list has seven entries: Claude Opus 5.5, Claude Opus 5, Claude Opus 4.8, Claude Sonnet 5.6, Claude Sonnet 5.5, Claude Sonnet 5 and Claude Haiku 5.5.

**Group B: Claude Opus 4.7.** Microsoft Foundry (hosted on Azure) is its only gap. Amazon Bedrock names it under both the Messages API and Managed Agents.

**Group C: Claude Opus 4.6, Claude Opus 4.5 and Claude Sonnet 4.6.** These three can be tracked as one row because their availability matches. They are missing from two places, the Messages API on Amazon Bedrock and Microsoft Foundry (hosted on Azure), and they appear in all the remaining Messages API and Managed Agents lists.

**Finding on Foundry.** "Runs on Microsoft Foundry" was too vague for the inventory, because the hosting decides the answer. Microsoft Foundry (hosted on Anthropic) lists 18 models, which covers Groups A, B and C. Neither hosting lists effort for Managed Agents; both list the Messages API alone.

**Flag on Claude Opus 4.5.** This model is deprecated on Anthropic-operated platforms, while partner-operated platforms set their own retirement schedules.